A tax-season bookkeeping helper for freelancers stores each answer as a plain string. The developer enabled automatic summaries for long chats and wonders whether the API remembers them between calls.

The client has to carry the summary. With threshold compaction (beta `compact-2026-01-12`, edit `compact_20260112`), the Messages API returns the summary in a `compaction` content block, and the conversation continues with the shortened prompt only when that block goes back on subsequent requests. Saving just the text loses it. The simplest fix in the Python SDK is to append the whole response content as the assistant turn:

```python
response = client.beta.messages.create(
    betas=["compact-2026-01-12"],
    model="claude-opus-5-6",
    max_tokens=16000,
    messages=messages,
    context_management={"edits": [{"type": "compact_20260112"}]},
)
messages.append({"role": "assistant", "content": response.content})
```

Appending `response.content` keeps the `compaction` block together with any text block that came after it, so no special case is needed for compacted turns.